Per-category token counts for a Claude agent's context are easier to compare with other figures when they add up to the size that API usage reports. One way to get there is to start from a rough estimate, characters divided by 4, and then rescale every category by the ratio of the reported total to the estimated total. In this Python snippet, `tokens` is one category's rough estimate:

```python
scale = api_total / total_est if total_est else 1.0
scaled = int(tokens * scale)
```

The Claude Cookbook's context engineering notebook pairs this `api_total / total_est` factor with its `chars // 4` estimate.